A lab technician has pasted his equipment purchase proposal into a new Claude conversation and holds a list of questions colleagues might ask about it. He wonders whether a correct answer alone tells him enough about how clear the proposal is.

Anthropic's doc-coauthoring skill, in the anthropics/skills GitHub repository, asks for more than that. In its manual Reader Testing, used when sub-agents are not available, the user puts questions to Reader Claude, a fresh Claude conversation with no context from the drafting. For each question, Reader Claude is instructed to provide three things: the answer, whether anything was ambiguous or unclear, and what knowledge or context the doc assumes is already known. The technician can then check whether Reader Claude gives correct answers or misinterprets anything, and he also learns where the wording was vague and what background his proposal takes as given.